# Error codes for EFS bucket attachment, grouped by where the fix lives

Attaching a Google Cloud Storage bucket to a workspace through the Admin API is part of customer-owned storage in Enterprise Frontier Safeguards (EFS, beta). A failed attach names its cause in `error.details.error_code`. A failure with any code below leaves everything unchanged, unless its `message` lists changes that were saved.

**Fix it in the request or the bucket**

- `human_review_on_with_external_storage`: attaching doesn't switch off Anthropic Human Review. Include `inference_data_privacy.human_review` with type `disabled` in the same request.
- `storage_not_attachable`: either the bucket hasn't been activated, or `external_storage_id` doesn't identify External Storage (Anthropic's record of a bucket) in your organization. Activate the bucket or fix the ID, then resend. A different reason in the `message` goes to your Anthropic account team.
- `storage_verification_failed`: `error.details.failed_checks` tells you what to do. Don't register another bucket until you have contacted the account team.
- `storage_profile_mismatch`: the workspace and the bucket need the same user profile, or neither may have one. The `message` gives the steps.

**Fix it in your organization's settings**

- `workspace_policy_violation`: the organization's policy refuses the request, for instance because it requires Anthropic Human Review. The policy has to change first.
- `baa_confirmation_required`: the organization has a Business Associate Agreement (BAA). Turn on EFS in the Claude Console and tick the checkbox about protected health information.

**Get it from Anthropic**

- `approval_required`: turning Anthropic Human Review off needs Anthropic's approval, so obtain it.

Three of these entries involve human review, and each has its own remedy: a field in the request, a policy change, or an approval.